The /alts-brief skill in Anthropic's Claude for Financial Advisors plugin tells Claude to offer only the follow-up directions a run can actually deliver. A fund-level look counts only for positions a platform actually returned, and a sleeve whose reads came back empty or `NOT CONNECTED` is not something waiting to be shown. Where no read returned positions at all, the close is shorter rather than padded. It offers the manual fallback, uploading a statement or export or pasting position details, which stands in for the directions.